`configs` on the computer toolset entry (`type: "computer_toolset_20260801"`) of the Claude Messages API (`POST /v1/messages`) holds overrides for individual members of the toolset, keyed by member name. Among its keys are `middle_click`, `mouse_move`, `right_click`, `screenshot`, `scroll`, `triple_click`, `wait` and `zoom`. Each key is optional and may be null, and a member keeps its defaults wherever its key is absent. The entry below turns zoom off through `configs.zoom.enabled`:

```json
{
  "type": "computer_toolset_20260801",
  "configs": {
    "zoom": {"enabled": false}
  }
}
```